A `denyRead` entry that Anthropic Sandbox Runtime (srt) cannot inspect on Linux, for instance under a parent made unsearchable or on a dead network mount, is replaced by a stand-in: the deepest directory above it that can be inspected. The stand-in hides more than was written. Nothing beneath it is readable, including `allowRead` carve-outs named there or resolving there. It is never `/`, so when only `/` is left the deny is not enforced, and the wrap logs which entry and why under `SRT_DEBUG`.